**Inline tool definitions, MCP tool-list pinning and typed toolset calls in the Anthropic C# SDK**

Inline tool definitions and MCP tool-list pinning (beta) were added to the Anthropic C# SDK in version 12.50.0, dated 2026-09-22. MCP stands for Model Context Protocol. Typed tool calls for the computer toolset and the browser toolset were a different addition, and they shipped about two weeks later in version 12.54.0, dated 2026-10-07.